E2B is the partner that publishes drivers for both beta toolsets in Anthropic's Python and TypeScript SDKs, browser and computer. The other three partners each cover one. Browser Use supplies a browser toolset driver, Browserbase supplies its Stagehand driver for the browser toolset, and Daytona supplies a computer toolset driver. A driver is the component that operates the browser or desktop on Claude's behalf.